**Reading the two setup calls of Claude Managed Agents, line by line (TypeScript)**

```ts
const agent = await client.beta.agents.create({
  name: "Coding Assistant",
  model: "claude-opus-5-6",
  system: "You are a helpful coding agent.",
  tools: [
    {
      type: "agent_toolset_20260401",
      default_config: { permission_policy: { type: "auto" } },
      configs: [
        { name: "web_fetch", enabled: false },
        { name: "web_search", enabled: false },
      ],
    },
  ],
});

const session = await client.beta.sessions.create({
  agent: agent.id,
  environment_id: environmentId,
  async_tools: { type: "enabled" },
  title: "Hello World Session",
});
```

The order of these calls is fixed. The second needs `agent.id`, which only the first can produce, because a session has no meaning until there is an agent for it to reference. The first call yields a versioned object that later sessions can reuse; the second starts one stateful interaction with it.

Inside `tools`, the entry of type `agent_toolset_20260401` is the agent toolset. Its `default_config` sets the default permission policy, here `auto`. Its `configs` list holds switches for individual tools, addressed by `name`. The two entries with `enabled: false` leave this agent without `web_fetch` and `web_search`.

In the session call, `environment_id` names the environment, the template used to provision the container where tools execute.

The `async_tools` line deserves the most attention. With `{ type: "enabled" }`, the agent can continue working and read incoming messages while its tool calls are still running. Setting it on new sessions is the recommended practice. Leaving the line out means the feature is off, and it cannot be switched on later, since the field is accepted only at creation. It also changes how the client answers tool calls, so the code that returns tool results has to account for it.